Users of a streaming chat interface notice how long they wait before the answer begins. If the interface never shows Claude's reasoning, the Claude API can be told to send no thinking text ahead of the streamed answer, which allows the answer to begin earlier. A team making this change should budget for the same cost per response, because the whole of the thinking is still charged. The change consists of setting the thinking `display` to `"omitted"`.